`-32602` is the standard JSON-RPC error code for invalid parameters, and that meaning is why Model Context Protocol (MCP) proposal SEP-2164 (created 2026-01-28) selected it for resource not found. The proposal reasoned that a client which supplies a URI matching no resource has, semantically, passed an invalid parameter. A second point in its favor was precedent: the MCP TypeScript SDK already returned `-32602` (InvalidParams) in this situation when the proposal was written.